# Code review: a Claude Code hook that prepares the shell environment

The submitted `SessionStart` hook is meant to configure the shell commands Claude runs later in the session:

```bash
#!/bin/bash
echo 'export NODE_ENV=production' > "$CLAUDE_ENV_FILE"
source ~/.nvm/nvm.sh
nvm use 20
```

**Right mechanism.** `CLAUDE_ENV_FILE` holds the path of a file where a hook persists environment variables for later commands. Claude Code offers it to SessionStart, Setup, CwdChanged, and FileChanged hooks only. A hook running in PowerShell lacks it, whether set by `"shell": "powershell"` or by default on Windows without Git Bash.

**Change `>` to `>>`.** Appending preserves what other hooks have written. Also guard the write with a check that the variable is set.

**Record what nvm changes.** Nothing from the setup commands reaches the file. Snapshot the exported variables before and after, then append the difference.

**Add the project's binaries.** Each Bash command runs the file's contents as shell code first, so a `$PATH` reference there is evaluated. That unescaped `$PATH` does stop PowerShell commands from receiving any of the variables, so include it only if Bash is what matters.

```bash
#!/bin/bash

ENV_BEFORE=$(export -p | sort)

source ~/.nvm/nvm.sh
nvm use 20

if [ -n "$CLAUDE_ENV_FILE" ]; then
  ENV_AFTER=$(export -p | sort)
  comm -13 <(echo "$ENV_BEFORE") <(echo "$ENV_AFTER") >> "$CLAUDE_ENV_FILE"
  echo 'export NODE_ENV=production' >> "$CLAUDE_ENV_FILE"
  echo 'export PATH="$PATH:./node_modules/.bin"' >> "$CLAUDE_ENV_FILE"
fi

exit 0
```